**Handoff note: reading our Python memory prototype as a Go or C# developer**

Our prototype gives a Claude Managed Agents agent a memory store on the Claude API. By default a session begins with a fresh context and loses its accumulated state at the end. A memory store, which is a beta feature, holds text documents that survive from one session to the next. The Python SDK code has three steps, and it assumes that `client`, `agent` and `environment` already exist.

```python
store = client.beta.memory_stores.create(
    name="User Preferences",
    description="Per-user preferences and project context.",
)
print(store.id)  # memstore_01Hx...

client.beta.memory_stores.memories.create(
    store.id,
    path="/formatting_standards.md",
    content="All reports use GAAP formatting. Dates are ISO-8601...",
)

session = client.beta.sessions.create(
    agent=agent.id,
    environment_id=environment.id,
    resources=[
        {
            "type": "memory_store",
            "memory_store_id": store.id,
            "access": "read_only",
        }
    ],
)
```

**Field names.** Python's `id`, `name` and `description` are spelled `ID`, `Name` and `Description` in the C# and Go SDKs.

**The identifier.** Store IDs begin with `memstore_`. This value, and not the store's name, is what the session receives when the store is attached.

**The middle step.** Seeding is optional. It loads reference material before any agent runs, and one memory may be at most 100 kB (about 25k tokens). The prototype attaches with `read_only` because the agent does not need to modify this material.

**Headers, if the port sets them explicitly.** The first two calls hit memory store endpoints and take `agent-memory-2026-07-22`. The third call attaches the store through a session endpoint and takes `managed-agents-2026-04-01`. Sending both values on a memory store call returns a `400` error. Amazon Bedrock is the exception to this split, since memory store requests there use `managed-agents-2026-04-01` as well.